**A teammate warned me that if my mod's `ui.render` hook causes a drawing error in a transcript row, the whole Claude Code session dies. Is that still true?**

That was the behavior before Claude Code v2.1.289. On those releases, a "threw while drawn" error in a transcript row ended the session with the message `Claude Code exited after an unrecoverable interface error`. From v2.1.289, you get a line naming the render site and the error, such as `first-mod: ui.render (ToolUse) threw while drawn: <error>; the engine drew its own`, and the site shows Claude Code's usual content. You still need to fix the value in your hook that caused the error for your own drawing to appear.